**Q: Webhooks skill for HTTP callbacks, websockets skill when I need events faster. Do I have the Zoom plugin's routing right?**

You do. The Query Routing Playbook in the partner-built Zoom plugin, found in Anthropic's knowledge-work-plugins repository, has a routing rule for each case. Receiving event callbacks via HTTP routes to `zoom-webhooks`, the skill for event lifecycle notifications. Needing a lower-latency event stream routes to `zoom-websockets`, the skill for persistent real-time event transport. When Claude's confidence about the route is low, the playbook suggests asking, "Is webhook latency acceptable, or do you require persistent low-latency events?" Both skills belong to the event and media group, which is added to a skill chain based on requirements.